Keeping the bucket apart from your sign-up AWS account is allowed with Enterprise Frontier Safeguards (EFS, beta) on Claude Platform on AWS. The Claude Console starts from your sign-up account by filling in its ID for you, so a bucket elsewhere requires one edit: change the **AWS account ID** value in the **Connect storage** dialog. Whichever account hosts this customer-owned storage, it stays unavailable to workspaces until **Test setup** has passed.